A restaurant franchisor holds a parent-organization Compliance Access Key and has two brands set up as child organizations. Its developer wrote a single scheduled job with one state file, expecting it to cover both.

Anthropic keeps a separate Access Transparency transparency log (beta) for each organization, so the job must be split: one copy of `axt-verify` per child, each with its own `--org` and `--state` file.

```bash
axt-verify --org <child A UUID> --state /var/lib/axt-verify/<child A UUID>.state run
axt-verify --org <child B UUID> --state /var/lib/axt-verify/<child B UUID>.state run
```

Each child's UUID comes from the Claude Console, not from the Compliance API responses under verification. The developer switches to the child in the account menu at the bottom of the Console sidebar and opens `platform.claude.com/settings/organization`, or reads the UUID from the parent organization's list of organizations in the Console.